**Briefing: Anthropic's Vision of the AI-First Enterprise**

**Subject.** Anthropic's Enterprise AI Transformation Guide sets out a vision under the heading "Make AI your competitive advantage." It describes what could change for an enterprise, and it is framed as a possibility, not as a measured result.

**The six-month picture.** The guide suggests that an enterprise could look radically different six months on, and it gives three illustrations:

- Engineers could ship features 5x faster, working with AI pair programmers that understand the entire codebase.
- Customer service teams could resolve complex issues in minutes instead of days with the help of AI agents.
- Financial analysts could run sophisticated models that once required teams of quantitative experts.

**The deeper argument.** Anthropic contends that the real transformation extends past task automation. It describes AI-first organizations as ones that reach better decisions more quickly, run experiments continuously, and surface insights buried in decades of institutional knowledge. Every employee in such an organization becomes a power user, according to the guide. It sums up its position in one sentence: "The question isn't whether AI will transform your industry—it's whether your company will lead that transformation."

**Companies cited.** Five enterprises are named as already transforming their operations with Claude: IG Group, Novo Nordisk, Cox Automotive, Palo Alto Networks and Salesforce.

**Entry points listed.** The guide points readers to Anthropic's Sales team for use cases and implementation strategy, to the API, the web interface or Claude for Work for piloting with teams, and to Claude Code for accelerating engineering workflows.